**Why did a deleted memory survive after I stopped my worker?**

*The agent deleted a memory file, then I shut down my self-hosted Managed Agents worker cleanly mid-session. New files made it to the store, yet the deleted memory is still there. Bug?*

This is the expected behavior in Claude Managed Agents (beta). When you stop a worker gracefully during a session, it uploads new and changed memory files and removes the store directories, but it sends no deletions. Stopping the session's work item has the same effect.

As a result, the memory your agent removed locally remains in the memory store. The exception is a deletion that an earlier sync had already carried out in the store.